The Inkbox connector's listing in the Claude marketplace shows three call tools and one channel status tool:

```
inkbox_call_get
inkbox_call_transcript_list
inkbox_calls_list
inkbox_channel_status_get
```

Calls are read-only in Inkbox, so the call tools serve for reviewing the history and text transcripts of calls that already took place. The connector cannot place, answer or end calls.